Connecting cloud spending to particular applications, features, teams and even individual users takes more than billing data; it depends on a map of how infrastructure costs relate to business activities. Building that map is the approach Anthropic's case study describes for Pelanor, a FinOps (cloud cost management) company, whose aim was for Claude to become an expert in the specific cloud environment of every customer.